**A Claude Code hook kept in its own file is missing from `/hooks`**

Suppose you wrote a hook in a separate file, ran `/hooks` to see the active hook configurations, and found no trace of it. The location is one likely cause. Claude Code expects user and project hooks inside a settings file, for example `.claude/settings.json` for a project or `~/.claude/settings.json` for your user, and only plugins get a dedicated `hooks/hooks.json`. Put the definition in a settings file, nested under the key named `"hooks"`.